A podcast network already lets producers reach its private transcript server from claude.ai. Now the ad-sales team has built a second internal server, and a developer wonders how requests would be told apart once both are connected.

In a Claude Enterprise MCP tunnel, which adds private Model Context Protocol (MCP) servers to claude.ai as custom connectors, the tunnel stack holds a route to each MCP server. The developer picks each route's name and points it at the server's internal HTTP or HTTPS URL. The name becomes a subdomain of the tunnel domain.

On a tunnel domain such as `abc123.tunnel.anthropic.com`, routes named `transcripts` and `ads` produce two different hostnames. The proxy container, `mcp-proxy`, matches each request's hostname to a route and sends the request to that route's server. An `http://` target leaves the hop from proxy to server unencrypted.